**Hand off a cleanup and hear how it went**

Priya, a data engineer, keeps postponing the removal of stale warnings, and she doesn't want to chase the pull request afterwards. Claude Tag, which works with GitHub repositories from Slack, can take the whole job in one message. The message hands off the change, sets a definition of done (the conditions that mark the task finished), and asks Claude to subscribe to the pull request it opens:

```text
@Claude in acme/data-pipeline, the deprecation warnings in the export module still reference the removed legacy-dates option. Remove the stale warnings and open a draft PR. Done means CI is green and the PR links back here. Then subscribe to your own PR, and when CI finishes or a review arrives, post here and tag me if anything failed.
```

An admin must have granted the repository to Priya's channel, and she names it in her first message.